An insurance company's archive job starts failing in a lopsided way. Listing the sessions that employees ran on their own machines works normally, yet every attempt to fetch what was said in them comes back with a server error. The company encrypts its Claude data with a key it manages itself.

The Claude Compliance API behaves this way when an organization's customer-managed encryption key cannot currently be used. Requests for local session transcript content return 503 Service Unavailable. Session metadata is still listed during that time, which is why the listing step succeeds.

The developer on call should check whether the customer-managed key is usable. The job should also treat these sessions as not yet archived: it can record them from the metadata listing, note the 503 against each, and avoid marking a session complete merely because it appeared in the list.